Single-region, rotating, administered by your own AWS account, and governed by a policy that mentions neither Anthropic nor the IAM roles: those traits describe the key that encrypts what Anthropic writes to your bucket. It is named by key ARN in the bucket's default encryption setting, with S3 Bucket Key turned on, and it should not be confused with a workspace's customer-managed key. It is the bucket's KMS key, which the setup file creates for customer-owned storage on Amazon S3 in the Enterprise Frontier Safeguards beta.